A missing `path` line, meaning a `relay.anthropic.com` hostname with no `path` line that names the forward proxy, fails the `doctor` check on a Claude Enterprise MCP tunnel client. `doctor` is the command that shows how the client connects to Anthropic. The repair has four parts:

1. Set the HTTP forward proxy's address for the tunnel client. On Helm, that goes under `tunnel.client.extraEnv`.
2. Remove any `NO_PROXY` entry that matches the hostname.
3. Apply the change.
4. Run `doctor` again.